**Q: My dashboard counts each artifact deletion event as one published artifact gone for good. The numbers look off. What am I missing?**

Two things about the Compliance API feed (`GET /v1/compliance/activities`). First, one artifact can have more than one `claude_published_artifact_deleted` activity, such as when its deletion is retried. That type covers a published artifact being deleted or unpublished by its creator, by an organization admin, through the Compliance API, or by Anthropic (for example, when it was removed for a policy violation).

Second, some removals are undone. `claude_published_artifact_restored` records Anthropic making an artifact that Anthropic had unpublished available again, and it reverses any `claude_published_artifact_deleted` activity recorded for that artifact. Count distinct artifacts and account for restorations.